**The `schedule` field of a Managed Agents deployment**

`schedule` is the optional part of a Claude Managed Agents (beta) deployment that says when it runs. It can be a cron schedule with an `expression` and a `timezone`. In a deployment returned by the Claude API, it also reports `last_run_at` and an `upcoming_runs_at` array of timestamps. This one covers weekday mornings:

```json
{
  "expression": "0 9 * * 1-5",
  "timezone": "America/Los_Angeles",
  "type": "cron",
  "last_run_at": "2026-03-16T16:00:09Z",
  "upcoming_runs_at": [
    "2026-03-17T16:00:00Z",
    "2026-03-18T16:00:00Z"
  ]
}
```